**Getting the JWT file into Python**

*New to this. My platform writes a JWT to disk for Sign in with Claude. How should my back end pick it up?*

Point the `CLIENT_ASSERTION_FILE` environment variable at the file's path, and read it through a small function:

```python
import os
from pathlib import Path

def client_assertion() -> str:
    return Path(os.environ["CLIENT_ASSERTION_FILE"]).read_text().strip()
```

The JWT is your client assertion, a short-lived token from your identity provider that authenticates your app to `auth.claude.com`. The file rotates, so the function opens it again on every call instead of holding on to an earlier value. The token's `aud` claim must be the **Expected audience** on your app's **Client authentication** tab. A public client has no assertion and skips this function. Sign in with Claude is currently in beta.